**Q: `GET /v1/organizations/plugins` only shows the plugins our organization itself owns, doesn't it?**

No, it is broader than that. List Plugins, one of the Claude API's beta Organization endpoints, returns the Plugins created under the organization:

```
GET /v1/organizations/plugins
```

That set has two parts. One is the Plugins in the organization's own plugin marketplaces, and the other is the Plugins in members' personal plugin marketplaces. A plugin marketplace is where a Plugin lives. Results come back newest first. A script that reads this list should therefore expect to see Plugins from members' personal marketplaces alongside those from the organization's own.